Lucía's chore chart renders in Claude as an MCP App and loads the MCP Apps SDK from a CDN. She is copying a TypeScript example that lets Claude add chores to the chart, and its first line differs from the import that she already has:

```ts
import { App } from "@modelcontextprotocol/ext-apps";
```

She should leave that line out and keep her CDN import. The line imports the package by name, which a browser can't resolve.

The rest of the example applies to her view, meaning one rendered instance of the app's UI in Claude. A view that loads the SDK from a CDN registers app tools, which let Claude change what the open app shows, through handlers. `onlisttools` returns the definitions, `oncalltool` checks the arguments and runs each call, and the `App` constructor takes `{ tools: { listChanged: true } }` as its second argument. App tools aren't available in every organization or conversation.